The internal marketplace at Uchenna Omar's company is approved, but one plugin in it, `deploy-helper`, is not ready for general use. He tried to narrow the allowlist to exclude that one item and could not find a way to express it.

In Claude Code, the allowlist `strictKnownMarketplaces` compares marketplace sources, such as a GitHub repository. It does not look at individual entries within a marketplace, so it cannot single out a plugin. The control for that is `enabledPlugins` in managed settings, where setting the plugin to `false` blocks it while the rest of the marketplace stays allowed:

```json
{
  "enabledPlugins": {
    "deploy-helper@your-marketplace": false
  }
}
```

The key takes the form plugin name, `@`, marketplace name, and it has to go in the managed policy.